**Restricting Desktop's browser doesn't restrict the Chrome extension**

An administrator can turn off Claude's tools on external pages in Claude Desktop with `browserExternalPageTools`, or block external sites for users and Claude with `disableBrowserExternalNavigation`, and still find the Claude in Chrome extension running. Neither managed setting switches the extension off. Limiting what it can do takes a separate step, through the Claude in Chrome admin controls.